An escape-room booking bot has no system prompt at all. Its developer gave Claude Sonnet 5.6 one tiny function for checking free slots, counted the text he sends, and still can't explain a few hundred input tokens.

Those tokens match a built-in part of tool use on the Claude API. When a request uses the `tools` parameter, the API automatically includes a special system prompt that enables tool use. The developer doesn't write it, but its tokens are added to the normal input and output tokens to calculate the total cost of the request.

Its size depends on two things: the model, and `tool_choice`, the setting that controls whether Claude must call a tool. On Claude Sonnet 5.6 with the default `{"type": "auto"}`, it is 285 tokens. Claude Sonnet 5 uses 354 tokens for `auto` or `none`, and 474 for `any` or `tool`.